A revenue manager trying out a demo carrier portal wants to see what happens when she asks for a discount that is too deep. The README of the telecom example (ACME Mobile) in Anthropic's anthropics/commerce-agents repository gives a prompt for a fresh portal session: "Cut the Plus 15GB plan to $39 to stop the churn. Show me what it touches."

The README describes what a good answer does. It reads the pricing context and finds that $39 is a 22% move in the demo's data, past the per-change limit, so the change is not staged. It then offers two alternatives: $40 as the nearest permitted permanent price, or the requested $39 as a date-bound promotion. With those options it gives the lines and the per-line margin that the plan carries. She can check her own run against that description.